Anthropic's Models API is the programmatic way to look up the limits and capabilities of a model such as Claude Haiku 5.5. Software can query it directly instead of relying on values that a person copied from a specifications table. For reference, the published specifications of Claude Haiku 5.5 (`claude-haiku-5-5` on the Claude API) include a 1M token context window, 128K max output tokens on the synchronous Messages API, and text and image input with text output.